**Checking a Sign in with Claude ID token signature by hand**

*I have no library that picks the key for me. How do I find the right key and verify the token?*

The ID token's header names the algorithm (`alg`) and the key (`kid`) that signed it. For Sign in with Claude, currently in beta:

1. Fetch the keys from the `jwks_uri` listed in the discovery document.
2. Confirm that `alg` is the **ID token signing algorithm** on your app's **Settings** tab in the Claude Console, allowing both ES256 and RS256 during a switch.
3. Pick the key whose `kid` and `alg` both match the header. With no match, refetch the keys, and reject the token if none matches again.
4. Verify the signature with that key, using a cryptography library for your language.

Once the signature passes, check the ID token's claims.